A platform engineer keeps writing one-off glue code to connect Claude to each internal system. A colleague suggests an open standard for this, and he wants lessons that include building both a server's tools and a client.

That standard is the Model Context Protocol (MCP), and Claude Academy's "Claude with Amazon Bedrock" course gives it a full module. "Model Context Protocol" starts with "Introducing MCP", "MCP clients" and "Project setup". It continues with defining tools with MCP, the server inspector and implementing a client. Resources get two lessons, on defining them and on accessing them, and so do prompts: "Defining prompts" and "Prompts in the client". The module wraps up with "MCP review" and a quiz. He will find it directly after "Features of Claude" and before "Agents".